Ran Liu, Chief AI Scientist at Amira, envisions AI supporting educators rather than replacing human teaching. In Anthropic's case study on Amira Learning, Liu said, "We need to work closely with teachers, administrators, and literacy coaches – the people who are closest to the students." Liu's stated principle is that AI should assist teachers and that what teachers need should determine how AI is used.